A developer's to-do list might read: annotate outgoing requests, log traffic, add custom retry behavior, and use a fallback model when a request is declined. Each item cuts across many Claude API calls. The Anthropic SDK offers one place for all of them, a hook that executes code before the HTTP client sends a request and after it receives the response. That hook is SDK middleware.